`bash` is the tool to consider when a `read_only` memory store must stay unchanged even in the agent's own view of it. In Claude Managed Agents self-hosted sandboxes, `read_only` stops uploads and nothing more, leaving `bash` free to modify the working copy under `/mnt/memory/`. Two remedies close the gap, and either is enough: disable the `bash` tool, or mount that memory path read-only.